**AI assistance disclosure in MCP contributions**

Disclosure of AI assistance is a ground rule of the Model Context Protocol (MCP) project. It requires contributors to say so when AI helped with what they contribute, and the rule covers any AI assistance. It stands beside a separate rule aimed at AI agents themselves, which must follow the `AGENTS.md` file in the `modelcontextprotocol/modelcontextprotocol` repository.